Tool search in the Claude API looks at more than tool names. When a Claude 4.5 or later model queries the catalog (the tool definitions that a developer sends in the request), the search runs over four kinds of text: the name of each tool, its description, the names of its arguments, and the descriptions of those arguments. For a `get_weather` tool, that covers the name `get_weather`, the description "Get the weather at a specific location", and the arguments `location` and `unit`.